**We look after sub accounts in Zoom, and I'd like our app to handle their API Connectors. Which scope fits, and how much can it do?**

The classic OAuth scope for this is `apiconnector:master`, which allows an app to view and manage a sub account's API Connector information. It sits in the Conference Room Connector (CRC) group in the Zoom plugin's `classic-scopes.md` reference, with seven associated APIs:

- List API Connectors
- Get an API Connector
- Create an API Connector
- Update an API Connector
- Delete an API Connector
- Get an API Connector's private key
- Update an API Connector's private key

Reading and changing both come under this one scope, including for the private key.